**How changes to a memory are recorded on Amazon Bedrock**

Suppose a memory in a memory store on Amazon Bedrock is changed once by an API call and once by a memory tool. Its history grows by two entries, because each change produces exactly one new entry whichever of those two paths it took. In the beta Claude API on Amazon Bedrock, these entries are called memory versions, and their IDs have the form `memver_...`.